Fifteen Zoom APIs for looking up user information share one classic OAuth scope. They read a user, the user list, a summary, settings, permissions, presence status and a token. They also check an email or PM room, list assistants, schedulers and collaboration devices, fetch collaboration device detail, and retrieve meeting summary templates and Meeting Template detail. The classic scopes reference of the Zoom plugin for Claude (`partner-built/zoom-plugin/skills/oauth/references/classic-scopes.md` in anthropics/knowledge-work-plugins) groups them under the label "View your user information", and that scope is `user:read`.